The main `SKILL.md` file of an Agent Skills skill should stay under 500 lines, according to the Agent Skills specification. Detailed reference material should be moved out into separate files. An agent loads the entire `SKILL.md` once it decides to activate the skill, while separate files, such as those in the optional `references/` directory, are loaded only when required.